Launch is on Friday for a city-cycling app's route-advice agent, and the developer is deciding what to do first on the server that was installed this morning: write the agents or adjust the server.

The server comes first. A newly installed self-hosted Claude Managed Agents server has five features switched off until a server setting enables each one:

- MCP servers
- Git repositories
- Web tools
- Environment variable credentials
- The Files API

Set up the ones that the application uses before creating its agents. The cycling agent reads road closures online and calls a mapping tool through MCP, so it needs web tools and MCP servers. Order matters because of how the gaps appear. An agent that names an MCP server can't be saved until setup is done, while an agent with the default toolset runs without web tools and gives no error.